**Two routes to version negotiation in MCP 2026-07-28**

A Model Context Protocol (MCP) client on protocol version 2026-07-28 can negotiate a version inline, using the per-request `_meta` field, without making a separate discovery call. For that reason a client is free to skip discovery altogether. A server has no such freedom: every server on this protocol version MUST implement the discovery method, whether or not a given client uses it. That method, mandatory for servers and a MAY for clients, is `server/discover`.